An intern at an architecture firm has asked for more Claude spending room, and the office administrator, Wei, has decided against it. Ignoring the ask leaves it sitting in the pending queue, so Wei wants to close it properly. The Claude Enterprise Admin API has an endpoint for this. It is in public beta for organizations on Enterprise plans with usage credits enabled.

Wei calls `POST /v1/organizations/spend_limit_increase_requests/{spend_limit_increase_request_id}/deny`, which denies a member's pending request for a higher spend limit, the cap on that member's usage credit spending. The ID in the path is prefixed `slir_`, for example `slir_01AbCdEfGhIjKlMnOpQrSt`. The response is a SpendLimitIncreaseRequest in status `denied`. Wei's Admin API key, passed in the `x-api-key` header, needs the `write:spend_limits` scope.